**`cost.total_cost_usd`**

`cost.total_cost_usd` is the estimated cost of the session in US dollars, included in the JSON that Claude Code gives a status line script on stdin. Claude Code computes it client-side at list price, unless a `modelPricing` table is in effect. Because it is an estimate, it may differ from your actual bill. The value resets to $0 when `/clear` starts a new session.

```json
{
  "cost": {
    "total_cost_usd": 0.01234
  }
}
```